# Decision guide: choosing a permission mode before Claude writes a mod

In Claude Code, a mod is a plugin whose code runs when events happen, and Claude can write one from your description. The session's permission mode affects whether you are consulted before that code loads.

**You want to be asked first.** Start a new session in `default` or `acceptEdits` mode, or switch to either one before you request the session's first mod. These modes also have you approve every file of the mod before Claude creates it. Claude Code asks because the destination, a per-mod directory under `~/.claude/dev-mods/` followed by the session's ID, is a protected path.

**You are comfortable with no question.** In `auto` and `bypassPermissions` modes, Claude Code can enable hot reloading on its own, and the mod loads when the turn ends.

**Nobody will be available to approve.** Expect no mod to load and no prompt to appear. This covers a session in `dontAsk` mode, and it covers the `claude -p` run that writes the mod when that run is in a mode that asks first.

Two other conditions also stop a mod Claude writes from loading, again with no question asked. One is an interactive session in a directory whose trust prompt you haven't accepted. The other is mods being disabled, whether by starting with `--safe-mode` or `--bare`, by setting `disableAllHooks`, or by your organization's managed settings.

Resuming is a separate case. Mods already sitting in a session's mods folder can load without asking when you resume that session, interactively or with `claude -p`. If you don't want one of them to load then, delete its directory.